**Q: A colleague told me the review step in the finance plugin's journal-entry skill is nothing more than confirming that the entry balances. True?**

That understates it. Confirming that debits equal credits is only the first item on the review checklist in the journal-entry skill of Anthropic's finance plugin (anthropics/knowledge-work-plugins). Before finalizing, Claude is also told to verify that the accounting period is correct and that account codes are valid and map to the right general ledger (GL) accounts. Further items check that amounts are calculated correctly with supporting detail, that department or cost center coding is correct, and that the memo or description is clear and specific enough for audit. Qualified financial professionals should still review the entry before posting.